**How to get the Clangd LSP plugin working in Claude Code**

The Clangd LSP plugin connects Claude Code to clangd, which is the official language server of LLVM/Clang, in order to assist with C and C++ code. Its page in the Claude plugin marketplace is claude.com/marketplace/plugins/clangd-lsp. Setup has two parts, because the plugin requires the clangd program to be present on your system.

**Step 1: Install clangd.** Pick the command for your operating system.

On macOS:

```
brew install llvm
```

On Ubuntu or Debian:

```
apt install clangd
```

On Windows:

```
winget install LLVM.LLVM
```

**Step 2: Install the plugin.** Add Clangd LSP to Claude Code from its marketplace page.

**Step 3: Open a C or C++ file.** With the plugin installed and clangd on the system, the language server activates automatically when such a file is opened.

**Step 4: Ask about the code.** According to the plugin's listing, Claude now has access to enhanced code understanding. The listing offers two sample requests. "What's wrong with this function?" asks Claude to look for a problem in one piece of code. "Find all references to this struct." asks Claude to locate every place where a struct, a C or C++ data type that groups fields together, is used.